**Q:** For a Claude Tag `basic` credential, I figured only the password is sensitive and the username is just a label. Is that how the API treats it?

**A:** The Claude Tag API (beta, Claude Enterprise organizations only) treats both as secret. A `basic` credential sends the pair with HTTP Basic authentication, and `username` and `password` are each required and each left out of API responses. The username can be the real secret: some services take their API key there. The `password` field may be an empty string, but it still has to be present:

```json
{"type": "basic", "username": "YOUR_API_KEY", "password": ""}
```

That object is the `auth` value in the request that adds the credential to a Bundle.